An event planner had Claude write instructions for drafting venue inquiries, and the result runs long. He hesitates to cut anything, fearing that some line has a hidden technical purpose he does not understand.

Those instructions form a skill, a set of written instructions that Claude opens when a job calls for it, and the text is open to editing. Each line is something he could have typed himself, so he is free to read it, question it and trim it. The test for what stays is whether a colleague would need that line to do the job. He goes through the file imagining a new coworker handed the venue inquiries: the guest count and date questions remain, while padding that a coworker could do without gets removed.